**Anthropic Support verified a Claude billing address for us that's separate from our card's address. If I put a new card on the account, does it get overwritten?**

No. Once Anthropic's Support team has verified a billing address that differs from your payment method address, that billing address won't automatically update when you change payment methods. This is an exception to the usual behavior on Claude Pro, Max and self-serve Team plans and on self-serve API accounts (usage tiers 1-4), where the billing address follows the payment method. Keep the reverse in mind as well: adding a card registered at a new location will not move your billing address, which is what determines how taxes are calculated on your Claude purchases.